**Where did all the stuff I added to Claude go? I had a few skills and connectors and can't find the old tabs.**

They're still installed and now live on the Plugins page, which replaces the Skills, Connectors, and Plugins tabs. To see them:

1. Click "Plugins" in the sidebar, or go to claude.ai/plugins.
2. Open Your plugins > Show all.
3. Use the quick filters to show plugins that contain only skills or only connectors.

These steps apply once the page reaches your plan, on the web or in the Claude Desktop app. It's available now on Free, Pro, Max, and Ultra plans, rolls out gradually to Team plans from November 30, 2026, and reaches Enterprise plans in the following weeks.